# Design note: what Inference hooks send and what they keep

Inference hooks let a Claude Enterprise organization's AI security server, an HTTPS service that it or its vendor operates, allow or deny governed requests. This note separates two questions: what the server is shown, and what is retained afterward. A frame here means the payload sent for one hook event.

## Visibility

| Frame | Included | Not included |
|---|---|---|
| Prompt and tool call | Message text, tool calls and their results, text extracted from attachments | System prompts, raw file bytes, raw image bytes |
| File (beta) | Metadata and sensitivity labels | The whole file, unless an Owner turns on **Send file content** |

File frames come from the `file` event. It fires in organizations with **Check files** on, for files that a file check covers, and it does so before storage.

## Retention of prompts and responses

The hooks system holds no copy of its own of prompt or response content. What it does store is the hook configuration and metadata about activity, for instance verdicts, timestamps and request identifiers.

The Claude product in use is a separate matter. It stores prompts and responses under its own data retention rules, and turning hooks on or off leaves that unchanged. A message blocked by a hook on claude.ai, for example, remains in the conversation.

## Retention of files

After the verdict, a file check keeps neither the file nor the file frame. Its own records contain no file name, no label and no content. Because the check happens first, a refused upload is never stored, which differs from the blocked claude.ai message that stays visible in its chat.